**Q: My laptop has Python 3.10 and I installed the `mcp` package ages ago. Am I good to follow the Python "Build an MCP server" tutorial?**

Not yet. The Python version of the Model Context Protocol (MCP) "Build an MCP server" tutorial (docs version 2026-07-28) has two system requirements:

- Python 3.11 or higher
- Python MCP SDK 2.4.0 or higher

Python 3.10 falls below the first minimum, so install 3.11 or later. Check your SDK version as well, because any release earlier than 2.4.0 misses the second requirement. The tutorial installs the SDK into a new `uv` project with `uv add "mcp[cli]"` on macOS/Linux, or `uv add mcp[cli]` on Windows. It also assumes that you are familiar with Python and with LLMs like Claude.